A procurement platform compares vendors for its buyers. The developer has attached a cheap helper called Web researcher to the lead agent and now needs to spell out when and how the lead should hand off work.

In a Claude Managed Agents (beta) multiagent session, the coordinator decides when to delegate, and its `system` prompt sets the policy. The prompt names the worker, asks for one self-contained task per spawn with several in parallel, and says when to start a workflow run, which handles many pieces better than a roster. For a lead on `claude-opus-5-6`, the Python `client.beta.agents.create` call can include:

```python
system="Plan the work. Delegate each independent, reading-heavy question to Web researcher, one self-contained task per spawn, several in parallel. When there are more questions than a few spawns can cover, start a workflow run that gives each to Web researcher."
```